Each time someone joins the infrastructure team, a senior engineer sits beside them and dictates the details of three build servers so they can run Claude Code remotely from Claude Desktop. Typos are common, and now and then someone removes a connection by accident.

The managed setting `sshConfigs` replaces that ritual for organizations on Team or Enterprise plans. It pre-configures SSH connections, which run Claude Code on a remote machine with the desktop app as the interface, so they appear in the environment selector where users choose where Claude runs.

Users can't delete these managed connections, and the only thing they can edit is their own **Worktree folder**. Desktop reads `sshConfigs` on the local machine, so the administrator delivers it to the engineers' computers rather than to the build servers.